What a given @Claude session can see and do is decided by how its configuration objects are layered. Those objects form a small set kept in the claude.ai admin settings: agents, agent scopes, identity profiles, and the attached presets, connections, repos and instructions. This account of @Claude configuration comes from `config-guide`, a skill in the claude-tag-troubleshoot plugin of anthropics/claude-tag-plugins.